**Resuming a Claude Code session after a claude.ai limit resets**

A coding session that has hit a claude.ai usage limit can pick up again once that limit resets. Anthropic's Claude Code began doing this on its own with release 2.1.234, continuing the session at the reset. Anyone who does not want the session to carry on automatically can run `/config` and switch off the entry labeled "Continue automatically at usage limit".